Two versions of a Claude-based classifier are compared, and the new one looks like the winner. It may now catch fewer real positives (lower recall) while being right more often when it does flag something (higher precision), or it may mislabel negatives at a different rate. Whether that shift is acceptable is the developer's call, and the call requires seeing it. One accuracy number will not show the change; a separate eval report column for every confusion-matrix metric will.